**Q: A colleague mentioned zaccl for Zoom Apps. That's a community project rather than one of Zoom's own, correct?**

Correct. The zoom-apps-sdk skill in the partner-built Zoom plugin, found in Anthropic's anthropics/knowledge-work-plugins repository, lists `harvard-edtech/zaccl` under community repositories, separate from the official samples by Zoom. The skill classifies it as a library and describes it as the Zoom App Complete Connection Library. It lives at https://github.com/harvard-edtech/zaccl. It's the one community entry that this skill names directly for Zoom Apps, which are web apps that run inside the Zoom client. For the full list of community repositories, the skill points to `general/references/community-repos.md`.